# The house look of Claude for Manufacturing

Claude for Manufacturing is a plugin in Anthropic's GitHub repository anthropics/claude-plugins-official, with skills for plant work such as quoting, writing nonconformances and reporting the morning numbers. Its README labels it a reference implementation that is not actively maintained. Many of its skills produce HTML artifacts, meaning pages that the user opens and reads, and the file `shared/artifact-style.md` defines a single visual system for all of them. The file calls this system the "house look". Its purpose is that every page a skill produces reads as the same product. Skills are told to read the file before building any HTML artifact and not to invent a new palette per skill.

The guide starts from what the pages are for. They are operating tools for a plant: a data quality report, a morning production report, a bad-actor ranking, a cost-basis sheet. For such tools the guide holds that legible and defensible beats flashy, and it excludes hero banners and marketing gradients. It states the aim in one phrase: "A shop drawing, not a landing page."

Consistency rests on design tokens. Every color and every font is a CSS custom property, and components never carry a literal hex value. Because of this, one override point recolors the whole page correctly.

The three font tokens all draw on the IBM Plex family:

```css
--font-display: 'IBM Plex Sans Condensed', 'Arial Narrow', sans-serif;
--font-body: 'IBM Plex Sans', -apple-system, BlinkMacSystemFont, sans-serif;
--font-mono: 'IBM Plex Mono', 'SF Mono', Consolas, monospace;
```

These fonts load from Google Fonts, which the guide describes as the one host the artifact sandbox allows.